**Q: Our Claude Code settings include an `availableModels` allowlist. If a subagent asks for a model that isn't on it, does the subagent just fail?**

It runs on a replacement instead. When the `availableModels` allowlist blocks the model set for a subagent (any subagent other than `web-fetch`), Claude Code takes the first option that applies:

1. If the blocked value is a family alias such as `opus`, the newest version in that family that the allowlist permits, provided your provider supports this substitution
2. The model in the `CLAUDE_CODE_SUBAGENT_MODEL` environment variable, if you've set it, subject to these same rules
3. The main conversation's model, or for a nested subagent the model of the subagent that spawned it

To get one specific model, replace the blocked value with one the allowlist permits.